`agent.mcp_elicitation`, the event by which an MCP server asks a person to act before it finishes a tool call, is sent by Claude Managed Agents on Amazon Bedrock (beta) only when two conditions hold. A person must have created the session, and the session's agent must name a gateway that takes the person's token. On any other session, such as one whose `created_by` is a `role_actor`, a tool call whose MCP server asks for an elicitation ends with an error result.